The month-end-prep skill in Anthropic's Small Business plugin checks Xero documents before it scans a receipts folder in Step 5. For each expense document above the attention threshold, Claude reads `has_attachments`. A value of true is recorded as "receipt on file (Xero)." A value of false sends Claude to the folder scan, and after that to asking the owner. A spend-money transaction, which is a payment made straight from the bank feed with no bill behind it, has no document to attach to and is handled like a QuickBooks expense with no attachment.